A fallback model in Claude Code is a model that can take a request instead of letting it fail. Claude Code can switch when the primary model is overloaded, unavailable, or returns another non-retryable server error, when a model isn't available to your account, when a safety classifier flags the request, or when an LLM gateway rejects it with its own 400, 401, 402, or 403 error. Some errors cause no switch: rate-limit and transport errors, authentication and request-size errors from the Anthropic API, and a denial by your organization's policy check.